**The fullscreen mode clipboard on Linux in Claude Code**

Fullscreen mode's clipboard handling in Claude Code was changed in version 2.1.161, released on June 2, 2026. On Linux it began using `wl-copy`, `xclip` or `xsel` when they are available. It also started copying to two destinations, the clipboard and the PRIMARY selection, which allows pasting with a middle click.